**Our wrapper adds the same settings to every Claude API call. If I put `inference_geo` in there, will Claude Haiku 4.5 just ignore it?**

It won't. Claude models earlier than Claude 4.6, such as Haiku 4.5 and Opus 4.5, don't support `inference_geo`, the parameter that selects US-only (`"us"`) or global (`"global"`) inference. A request to one of those models that includes the parameter returns a 400 error.

Have the wrapper add `inference_geo` only when the target is Claude 4.6 or later, and leave it out entirely for older models. Pricing follows the same split: pre-4.6 models always bill at standard rates, while `inference_geo: "us"` on Claude 4.6 and later applies a 1.1x multiplier to all token categories.